By coincidence, the Model Context Protocol (MCP) server that Lucas maintains takes an option of its own called `--cli`. He fears his debugging tool will swallow it, and he has written a wrapper script whose only purpose is to hide that option.

The wrapper is unnecessary with the MCP Inspector. Its launcher, `mcp-inspector`, recognizes the mode flags that choose a client (`--web`, `--cli`, `--tui`) only at the front of the command line. The first token that isn't one of those three ends launcher parsing, and everything after it is forwarded to the client unchanged.

```bash
mcp-inspector --cli node server.js --cli   # mode is CLI; the trailing --cli goes to server.js
```

In this command the leading `--cli` selects the CLI client, and `node` ends launcher parsing. The same rule means that Lucas must put a mode flag first when he wants it to select a client.